# Decision guide: adopting or upgrading the Anthropic SDK for Python

Four questions settle whether the Anthropic SDK for Python fits a project and what to do before adding it.

**Does a Python application need to call Claude?** That is the job of this SDK. It gives Python programs access to the Claude API.

**Which Python version does the project run?** The minimum is Python 3.10. A project on 3.10 or anything newer qualifies. One that runs on an older interpreter falls below the requirement and has to move up first.

**Is this a new install or an upgrade?** A project that has never used the SDK has nothing to migrate. A project that already depends on a `0.x` release should consult the v1 migration guide, which is kept as `MIGRATION.md` in the anthropics/anthropic-sdk-python repository and is written for developers making that upgrade.

**Which license covers the code?** The answer depends on when the code was released or merged:

| Code | License | File in the repository |
|---|---|---|
| The project, apart from the two cases below | Apache License, Version 2.0 | `LICENSE` |
| Versions released before the change from the MIT License | MIT License | `LICENSE-MIT` |
| Third-party contributions merged before that change | MIT License | `LICENSE-MIT` |

As an example, a team with a Python 3.11 service on a `0.x` release already satisfies the interpreter requirement, and its next step is the v1 migration guide.